Claude Tag can keep going on a task while team members move on to other priorities. It lets them know when the work is done or when a decision needs their input. Checking in and following up is possible from any device that the workspace is connected to. Claude Tag adds Claude to channels in a team workspace like Slack and is available for Team and Enterprise accounts.